"How does it decide which passage is closest?" a junior engineer asked Lucia during a review of their airline's crew handbook assistant, which passes handbook passages to Claude. Lucia knew the database returned good matches but wanted to explain the arithmetic.

In a retrieval-augmented generation (RAG) pipeline, the vector database uses cosine similarity to determine which embeddings are most similar. Embeddings are vectors, lists of numbers that represent pieces of text, and cosine similarity measures the cosine of the angle between two of them. It is calculated with the dot product formula:

```
cos(a) = (A · B) / (||A|| · ||B||)
```

Here A and B are the two vectors, A · B is their dot product, and ||A|| and ||B|| are their magnitudes. For the handbook assistant, one vector is the crew member's embedded question and the other is a stored chunk. The most similar chunk goes into Claude's prompt.